A student-run resale service checks used-textbook listings with an agent on `claude-haiku-5-5`. Its prompt says to capture an image of every page first, although most checks need only a title, an edition and a button. Input token counts are higher than the team expected.

With the browser use tool (`browser_toolset_20260801`), the advised order is the reverse: read the accessibility tree with `read_page` before calling `screenshot`. For a typical page, a tree read often uses fewer input tokens than an image. It also hands Claude element references, tags like `[ref_4]`, which it can act on straight away.

Screenshots keep their place. When the agent must judge a cover photo for damage, or when visual layout or rendering state matters, `screenshot` is the right observation. The prompt helps steer this, so the team can rewrite it to ask for a tree read first.